**Three IDs: which goes where?**

*I'm juggling agent, environment and session IDs in my Claude Managed Agents script and losing track. Which call wants which?*

The first two go into session creation, and the third comes out of it. In the Python SDK for the beta:

```python
session = client.beta.sessions.create(
    agent=agent.id,
    environment_id=environment.id,
    title="Quickstart session",
)

print(f"Session ID: {session.id}")
```

Watch the asymmetric names: the agent's ID is passed as `agent`, while the environment's ID is passed as `environment_id`. A session is a running instance of the agent inside that environment.

For messaging, use `session.id`. It is the argument to `client.beta.sessions.events.stream(session.id)`, which opens the event stream, and the first argument to `client.beta.sessions.events.send`, which delivers your events to the session.